A florist network's cloud alerts light up with reads of versioning, lifecycle and encryption settings on the bucket for its Claude-based delivery-notes assistant. Some arrive well after onboarding, and the developer is about to treat them as probing by a stranger.

Such reads fit the verify role in the Enterprise Frontier Safeguards (EFS) setup for a customer-held Amazon S3 bucket. Anthropic uses `anthropic-efs-${RoleDigest}-verify` for "Test setup" and for later checks too. Its read access to bucket settings includes:

- `s3:GetBucketVersioning`
- `s3:GetLifecycleConfiguration`
- `s3:GetEncryptionConfiguration`
- `s3:GetBucketPublicAccessBlock`
- `s3:GetBucketPolicy`
- `s3:GetBucketTagging`
- `s3:GetIntelligentTieringConfiguration`

The list is partial; the `ReadBucketConfiguration` statement names further `Get` actions, such as `s3:GetBucketLocation`. The role may also call `s3:ListBucket` when the prefix matches `inventory/*` or `safeguards-data/inventory/*`. Comparing the caller with the stack's `VerifyRoleArn` output tells the developer whether an alert came from this role.